`/plugin`, run at the Claude Code prompt, shows which mods a terminal session loaded. Mods are plugins whose event handlers run inside Claude Code. Look below the tabs for a dim line that gives the count of loaded mods and their names:

```text
1 mod active · first-mod
```